**Q: The fulfillment system my agent has to query lives on our internal network. Do I need to build a separate service that listens for the agent's tool calls and relays them?**

A separate service isn't required if you use a self-hosted sandbox with Claude Managed Agents (beta). Custom tools are tools that your own code executes, and the sandbox worker can be that code. It handles the agent's `agent.custom_tool_use` event, runs the tool, and posts the `user.custom_tool_result`.

The location sets the tool's reach. Because it runs inside your sandbox, the tool can use the internal services, credentials and network egress that you configured for that sandbox, and nothing more. So the fulfillment system has to be among the things the sandbox can reach. With a prebuilt worker, use the SDK worker, since the `ant` CLI worker can't register custom tool implementations.